GLM-5.3 is an AI model that, according to Anthropic, can autonomously build end-to-end cyber exploits. Anthropic made this claim in "GLM-5.3 and the spread of advanced cyber capabilities," an article dated September 29, 2026. The same article said that GLM-5.3, unlike other frontier models, was released without meaningful safeguards to limit misuse.